**Borrowing from IDE themes and cultural aesthetics**

IDE themes and cultural aesthetics can serve as inspiration when Claude chooses a palette for a web interface. The accompanying instructions are to let a few colors dominate and set them off with sharp accents, to keep the theme uniform through CSS variables, and to select distinctive typefaces. Behind the content, a solid fill gives way to stacked CSS gradients, geometric patterns or effects tied to the context, so the page gains depth. All of these requests appear in `<frontend_aesthetics>`, Anthropic's sample system prompt for front ends built with Claude Opus 4.5 or Claude Opus 4.6.